**Could the session's credential be used to write to a protected store?**

Calls to the memory-store endpoints that try to write with a self-hosted session's `secret` are rejected for a protected store, so the restriction does not depend on the sandbox alone. Inside the Claude Managed Agents (beta) sandbox, the agent meets the restriction as tool errors from `write` and `edit` when it targets files in the store's directory. Those refusals are the sole memory errors an agent sees. The attachment setting behind both behaviors is `access: "read_only"`.